**Why add a minimum version when I'm already enforcing the org sign-in for Claude Code? And could it lock people out?**

Some earlier Claude Code versions ignore `enforceAnthropicSignIn`, the managed setting that requires the organization sign-in for cloud provider and gateway sessions. Setting `requiredMinimumVersion` blocks earlier versions, those included.

```json
{ "requiredMinimumVersion": "2.1.336" }
```

It can lock people out. Developers on Claude Code's `stable` release channel can't start Claude Code until that channel reaches the version you set, so move them to the `latest` channel before you deploy the key. Also leave the key off computers that run Claude Desktop on your organization's provider.